**I assumed I'd have to memorize commands before the Hugging Face Skills plugin would do anything in Claude Code. Is that the case?**

You don't have to, because the skills in Hugging Face Skills can be invoked with natural language prompts. The plugin's marketplace listing gives four examples:

- "Train a model on my dataset using SFT"
- "Create a new dataset for instruction tuning"
- "Run evaluations on my model and update the model card"
- "Query this Hugging Face dataset with SQL"

SFT, in the first prompt, is one of the four methods that the model training skill covers. Slash commands exist as well: `/hugging-face-model-trainer` fine-tunes LLMs on cloud GPUs, `/hugging-face-datasets` manages datasets, and `/hugging-face-evaluation` runs benchmarks.